"Why not have the agent look at every unusual reading?" asks a new site reliability engineer reviewing her team's Claude monitoring setup. She also wonders why the agent is restricted even on the biggest spikes.

The answer in Claude Academy's AI-native SDLC playbook is chance. Sigma (σ) is the standard deviation of a metric's readings. If a steady metric follows a bell curve, about one reading in six lands above the mean plus 1σ, one in 44 above 2σ, and one in 740 above 3σ. At 720 hourly readings a month, noise alone produces about four a day above 1σ, 16 a month above 2σ, and one a month above 3σ. So the 1σ tier only logs. The 3σ tier, which noise trips about monthly, still holds Claude to gated routes: a PR into the review gate or a pre-approved runbook.